**Worked example: testing a new scheduled deployment**

Suppose a founder is using launch-your-agent, Anthropic's Claude Code skill for building on Claude Managed Agents, and wants an agent to run every Monday morning. A scheduled deployment is the object that runs an agent on a cron schedule. The skill's API reference covers three points where this job can stall.

The first is the path. The docs page for the feature is named `scheduled-deployments`, but the resource lives at `/v1/deployments`. When a path returns a 404, the skill's advice is to check the live docs for the exact resource path before concluding that the feature does not exist.

The second is the test run. With the deployment created and its ID in `DEPLOYMENT_ID`, the founder wants a session immediately. A curl call with no body defaults to GET, and the run endpoint answers that with a 405. An explicit `-X POST` and an empty `{}` body fix it:

```bash
BASE=https://api.anthropic.com/v1
H=(-H "x-api-key: $ANTHROPIC_API_KEY" -H "anthropic-version: 2023-06-01" \
   -H "anthropic-beta: managed-agents-2026-04-01" -H "content-type: application/json")
curl -X POST -d '{}' "$BASE/deployments/$DEPLOYMENT_ID/run?beta=true" "${H[@]}"
```

The third is review. The skill instructs Claude to offer a Console link without being asked, and to point it at the object that has just become reviewable instead of stopping at a list page. Here that object is the new deployment, at `…/deployments/<DEPLOYMENT_ID>`, a link the skill says to confirm on first click. The list page it extends is marked as documented and includes a cron builder:

```
https://platform.claude.com/workspaces/<workspace>/deployments
```